Changed settings are a silent effect of server-side fallback, the beta Claude Messages API feature that hands a refused request to a different model. Three settings are affected: effort level, thinking type and fast mode. A fallback model that lacks the one the request asked for uses its own default. The API returns no error when this substitution happens.